`CLAUDE_CODE_SKIP_PROMPT_HISTORY` is an environment variable that stops Claude Code from writing session transcripts and also from recording prompt history. It applies to three kinds of session: interactive sessions, sessions run with `claude -p`, and Agent SDK sessions. Setting it does not leave the disk untouched. Claude Code still saves some session files, for example debug logs while debug logging is on.